**Q: I count several `*_supported` fields in the model entries for self-hosted Claude Managed Agents. What does each one declare?**

There are five, and each tells the server whether the model in that `models.settings` entry accepts something:

- `fast_supported` covers `speed: "fast"`.
- `inference_geo_supported` covers `inference_geo`.
- `forced_tool_choice_supported` covers a request that forces the model to call one tool.
- `system_message_supported` covers `system.message` events in sessions on the model.
- `effort_supported` covers an effort level.

Be careful with `system_message_supported`. Set it to `true` only after you confirm that your inference provider accepts a message with the `system` role on that model. If the provider refuses, every later turn of a session that received the event fails, even after you set `false`. For a model already in the built-in catalog, omitted fields keep their built-in values.